**Q: If a spend limit increase request in the Claude API shows the resolution `decision`, that means one of my own API calls handled it, doesn't it?**

Not necessarily. A resolution says how a spend limit increase request was resolved, and `decision` covers every resolution other than automatic approval. It includes three routes:

- an approve or deny call to the API
- an admin's action in claude.ai
- an action by Anthropic

The other value, `auto_approval`, applies when the request was approved automatically under the organization's auto-approval setting. A request that an admin denied in claude.ai is marked `decision`, just like one that your code approved through the API. The Claude API carries this information in the `SpendLimitIncreaseRequestResolution` type.